**We've been assuming that updating a memory in a Claude API memory store overwrites its previous version. Is that right?**

That assumption is wrong. In a Claude API memory store (beta), every change to a memory adds one new memory version, an entry in the memory's history that records the change and who made it. Three changes to a memory therefore produce three versions.

Once a version has been written, redaction is the only thing that can change it. Later updates to the memory leave earlier versions as they are. To alter an old version, redact it with:

```
POST /v1/memory_stores/{memory_store_id}/memory_versions/{memory_version_id}/redact
```

After redaction, retrieving that version returns `content`, `path`, `content_size_bytes` and `content_sha256` as `null`.